**Three sentences in, three vectors out: embedding text in Python**

Give Voyage AI's `voyage-4` model three strings and you get three embeddings back, each a vector of 1024 floating-point numbers at the default dimension. An embedding is a numerical representation of text that lets you measure semantic similarity. In Python, the input goes in as a list of strings and the output comes back in the `embeddings` attribute of the result. The call that does this is `vo.embed()`, on a client from the `voyageai` package:

```python
import voyageai

vo = voyageai.Client()
texts = ["Bees pollinate flowers.", "Trains run on rails.", "Bread needs flour."]
result = vo.embed(texts, model="voyage-4", input_type="document")
print(len(result.embeddings))  # 3
```